Java's `runner.setNextParams(...)` stands alone among the take-over calls of the Claude API tool runner (beta): it stops the tool function with no condition attached. A take-over means sending the assistant message and a `tool_result` for every call yourself, from the loop. Ruby's `runner.feed_messages` stops the function as well, but `max_iterations` ignores those turns. In TypeScript and PHP, `pushMessages` stops it only when every call receives a `tool_result`.

```java
runner.setNextParams(...)
```